**claude.ai account skills in self-hosted sessions**

Skills enabled for a person's claude.ai account are downloaded into the session's config directory when that person starts their own Claude Code session in a self-hosted environment (public beta, Team and Enterprise plans). Two cases differ: a cloud scheduled task run doesn't get its owner's skills, and a session that sends model requests to Bedrock or Agent Platform downloads none. For a skill those sessions need, add it to the runner image or, outside a project thread, commit it to the repository's `.claude/skills/`.